**Q: My manager asked which release our Claude Enterprise MCP tunnel is on. I tried `helm list -n mcp-tunnel` from a teammate's notes, but our tunnel runs under Docker Compose. What should I check?**

Open the `.env` file in the deployment directory and read the image digests there. That `helm` command is for installs made with `helm`; on Docker Compose, the digests are how you identify the release.

Match them against the digests published for each release. These two belong to release 3.0.0, from December 15, 2026:

- `tunnel-gateway` (proxy image): `sha256:c146ff0fe686494319ef97252d598165e0ae04f75ab0be15b1639bb4db176593`
- `tunnel-client` (tunnel client image): `sha256:c2c8d7e0b49f5cd892d76e9912d87a7c543d929425637d7d2fa7a57d1444f94b`

If your `.env` file holds those values, tell your manager 3.0.0. Releases are listed under their Helm chart version even when you deploy with Docker Compose.